**Q: I figured Anthropic only supports the newest Helm chart for Claude Enterprise MCP tunnels, and that support covers the chart but not the container images. True?**

Neither part is right. Anthropic supports Helm chart 3.0.0 and every later chart for Claude Enterprise MCP tunnels, so support has a floor and is not limited to the latest version. It also extends to the images that belong to those releases. For release 3.0.0 of December 15, 2026, those images were `tunnel-gateway` `v1.0.0` and `tunnel-client` `v0.4.9`.

A chart older than 3.0.0 falls below the supported minimum. That minimum can rise, and Anthropic gives notice before raising it. To compare an install made with `helm` against the minimum, check its chart version:

```bash
helm list -n mcp-tunnel
```